Groups, the named sets of members in Claude Enterprise, are the unit that nearly every control attaches to. Surfaces (products such as Cowork and Claude Code), connectors, governance and caps are configured for a group instead of for individual members. The exception is a handful of settings that act as organization-wide ceilings. If no existing group matches the members a control should cover, the organization likely needs another one.